Access Transparency coverage is anchored to the organization's enrollment date. Human access by Anthropic personnel to content written to the Claude API on or after that date is covered, with a possible delay of up to 2 hours after enablement. Older content has no such guarantee. Events might still appear when personnel access content written before enrollment, but an organization cannot depend on them, because the feature is not guaranteed to be retroactive.